# The Task Board in the Email Agent Demo

The email agent in the anthropics/claude-agent-sdk-demos repository has a UI State and Components System, written in TypeScript with a React frontend. It keeps structured data ("UI state") apart from the components that draw it. A complete Task Board example ships with it.

Four files make up the board. Its state template is `agent/custom_scripts/ui-states/task-board.ts`, and its React view is `client/components/custom/TaskBoard.tsx`. Two actions change the data: `create-task.ts` adds new tasks, and `update-task-status.ts` moves a task from one column to another.

Tasks are arranged in three Kanban columns: To Do, In Progress and Done. A user can add one by asking the agent, for example, "Create a task to review the quarterly report, high priority, due next Friday". The system can also extract action items from emails, so that tasks appear automatically and link back to the emails they came from.

The example follows the project's general layout. Under `agent/custom_scripts/`, the `ui-states/` folder holds state templates, while `actions/` and `listeners/` hold code that updates UI state, such as `task-extractor-listener.ts`. The `components/` folder there is for component metadata, not React code, and `.logs/ui-states/` collects state update logs. React components and `ComponentRegistry.ts` sit in `client/components/custom/`. The backend managers, `ui-state-manager.ts` and `component-manager.ts`, are in `ccsdk/`.

Anything built on the system gets the same features as the board. Data survives across sessions, changes propagate in real time over WebSocket, and templates reload automatically when their files change. Every state change is logged to JSONL as an audit trail. State is typed with TypeScript generics, components can trigger actions from the UI, and the state stays independent of how it is presented.